**Q: My team and I want to write a project brief together with Claude. I assumed only one of us could work on Claude's output, and we'd have to paste it elsewhere to collaborate. Is that right?**

No. Claude Docs creates living documents, which are rich-text pages that you and Claude write together. You and your colleagues can edit the same doc at the same time, and changes save as you go. Claude drafts in front of you, asks clarifying questions and explains its choices in comments.

Claude Docs is for paid plans with the doc experience turned on, and on Team and Enterprise an admin has to have turned it on. Direct editing happens on desktop or web, and each colleague you share with needs a Claude account to open the doc.